Before choosing a 5.x model for an agent that must handle several tool requests per turn, check the model ID. `claude-haiku-5-5` qualifies. So do `claude-sonnet-5`, `claude-sonnet-5-5` and `claude-sonnet-5-6`; `claude-opus-5`, `claude-opus-5-5` and `claude-opus-5-6`; `claude-mythos-5`, `claude-mythos-5-1` and `claude-mythos-5-2`; and `claude-fable-5`, `claude-fable-5-1` and `claude-fable-5-2`. The preview model `claude-mythos-preview` qualifies too. All of them support what Claude Platform calls parallel tool use.